Amara freelances across several client repositories. She installed a Claude Code plugin for one client's work and wants to control which settings file records such changes, without opening and editing the files by hand.

The `--scope` flag of the `claude plugin` shell subcommands handles this. Its value names the settings file that the command writes to, and it takes `user`, `project`, or `local`. For a plugin that belongs with one client's project, she passes:

```bash
claude plugin install formatter@my-marketplace --scope project
```

On `claude plugin install`, leaving the flag out means `user`. One subcommand accepts a fourth value: `claude plugin update` also takes `managed` in addition to `user`, `project`, and `local`.